Proposal-builder, a skill in Anthropic's small-business plugin, sets a price through a three-step method. First, Claude finds comparable jobs, meaning past invoices and proposals for similar work. Second, it builds the new price from a comparable and adjusts for whatever differs, writing out the arithmetic. Third, it checks the resulting figure against the owner's rate card (the business's own list of prices), a step that applies only if such a card exists.